**Which web fetch version should I pin if I want both fresh fetches and trimmed responses in one tool definition?**

Pin `web_fetch_20260318`. Claude's web fetch tool gained these two controls in different versions. The `use_cache` parameter, which decides whether cached page content may be returned, works from `web_fetch_20260309` onward. The `response_inclusion` parameter, which decides whether fetch results consumed by completed code execution calls stay in the response, arrived with `web_fetch_20260318`. That makes `web_fetch_20260318` the earliest version that takes both:

```json
{
  "type": "web_fetch_20260318",
  "name": "web_fetch",
  "use_cache": false,
  "response_inclusion": "excluded"
}
```

Check your platform as well. Microsoft Foundry deployments hosted on Azure support only `web_fetch_20250910`, so neither parameter is available there. Foundry deployments hosted on Anthropic support every version.